"Quick Probes" is step 6 of the WebSockets preflight runbook in the Zoom plugin, a partner-built Claude plugin in the anthropics/knowledge-work-plugins GitHub repository. It lists three results to confirm on a Zoom WebSockets integration. The access token request succeeds and returns JSON. The WebSocket connects and receives at least one subscribed event. The reconnect path works after the connection has been forcibly disconnected.